**One configuration across terminal, IDE and desktop**

Someone who moves between Claude Code in the terminal, in VS Code, in JetBrains and in the desktop app doesn't need a separate configuration for each. All four run locally and load one common set of JSON settings files. That sharing doesn't fully carry over to a Claude Code cloud session, which executes on another machine and picks up just a subset of those files, so a setting that works locally may be absent there.